With a release close, Grace, a tech lead at a museum's web team, needs to pick between several designs and wants both an opinion and the final say. Phase 4, Architecture Design, of the `/feature-dev` command in the Feature Development Plugin (anthropics/claude-plugins-official) provides both after its code-architect agents, which each design an approach, report back.

Claude is told to review all approaches and form an opinion on which fits this specific task best, considering small fix versus large feature, urgency, complexity and team context. It then presents a brief summary of each approach, a trade-offs comparison, its recommendation with reasoning, and the concrete implementation differences. The last step is to ask the user which approach they prefer, so the choice stays with Grace.